**Q: New to the Plugins API here. There's an endpoint called "Update Plugin", so I figured that's where I change how a plugin gets installed for people. Which field do I send?**

There is no such field on that endpoint. Despite the broad name, Update Plugin (`POST /v1/organizations/plugins/{plugin_id}`) changes and pins the version served to members through its `served_version_id` body parameter, and it writes no installation settings. A Plugin's installation settings are written at a separate path of the Plugins API:

```
/v1/organizations/plugins/{plugin_id}/installation_settings/{target}
```

Both belong to the Plugins API, which is offered to Claude Enterprise organizations, except those with HIPAA readiness enabled.